Right after signing in to a second organization, a Terraform run against the Claude API can stop with an error before it plans or applies anything. The login, for example `ant auth login --profile research`, changed the active profile. Any Anthropic provider block that doesn't set `profile` now follows it, except when an environment variable precedes it in the lookup order, and the profile's organization doesn't match that block's `organization_id`. Switching the active profile back clears the mismatch:

```sh
ant profile activate default
```